A regional newsroom builds a story-digest agent whose sessions are launched by a Claude Managed Agents deployment. To keep costs in check, an engineer wrote a watcher script that estimates spending and interrupts any run that seems to pass $20.

The platform can enforce that limit itself. Session budgets (beta) are hard spend ceilings priced at public list rates, and a deployment takes exactly the same `budget` object that a session takes. It can be supplied when the deployment is created or added later through an update, so the existing deployment doesn't have to be rebuilt:

```json
{
  "budget": {
    "type": "limit",
    "max_list_cost": { "amount": "2000", "currency": "USD" }
  }
}
```

`type` is always `"limit"`. The `amount` is a string of whole US cents, which makes `"2000"` equal to $20. The deployment copies this cap onto each session it starts afterward, limiting every run separately.